A wedding photographer, Elias, has finished jobs crowding his list of workspaces in Claude. He hesitates to delete them, since couples sometimes come back a year later with questions.

Archiving a Claude project suits completed or inactive work that may be needed again, whereas deleting is permanent. Elias opens a finished project, clicks the three dots ("..." button) in the upper right corner and confirms that he wants to archive it.

Archived projects appear at the bottom of the main projects list and can be opened from the archived projects tab on the Projects page. Their conversations remain accessible, so he can reread what was planned.

If Elias later wants one gone for good, he has to unarchive it first, because an archived project cannot be deleted.